An alert fired at a parcel locker company because a monitoring check saw a null field and a status that didn't look finished, seconds after a script told Anthropic about an Amazon S3 bucket. The on-call developer wonders if something broke.

Those values are what a fresh registration returns for Enterprise Frontier Safeguards (EFS, in beta) customer-owned storage. The Admin API answers with an External Storage, Anthropic's record of the bucket:

```json
{
  "type": "external_storage",
  "id": "estrg_01SDCCSbTxrXDpWc1phhtcfK",
  "display_name": "Claude retention",
  "provider_config": {
    "type": "aws",
    "account_id": "111122223333",
    "bucket_name": "acme-claude-retention",
    "region": "us-east-1"
  },
  "status": {
    "type": "pending_configuration"
  },
  "setup_template_version": null,
  "created_at": "2026-10-08T17:00:00Z",
  "updated_at": "2026-10-08T17:00:00Z"
}
```

A new record starts with `status.type` set to `pending_configuration` and `setup_template_version` set to `null`. The `display_name` and `provider_config` repeat what the script sent, and two timestamps show creation and update times. The developer changes the check to accept this state after registration.